An API gateway in front of a wholesale florist's OAuth server drops any token request that lacks client credentials. Requests made for customers' Claude agents never reach the handler.

The gateway rule has to allow them, because a workload authorization grant request from Claude Managed Agents (beta, by request) carries no client ID or secret. The grant, a short-lived JWT identifying the agent and its organization, sits in the `assertion` parameter of a form-encoded POST, shown here with line breaks added:

```http
POST /token HTTP/1.1
Host: auth.example.com
Content-Type: application/x-www-form-urlencoded

grant_type=urn%3Aietf%3Aparams%3Aoauth%3Agrant-type%3Ajwt-bearer
&assertion=eyJhbGciOiJFUzI1NiIs...
&resource=https%3A%2F%2Fmcp.example.com%2Fmcp
&scope=tickets%3Aread
```

Decoded, `grant_type` is `urn:ietf:params:oauth:grant-type:jwt-bearer`. The florist's authorization server must accept these RFC 7523 JWT bearer token requests without client authentication, and it must let the team inspect the JWT's header and claims.